**Q:** To change a participant's video quality mid-call in the Zoom Video SDK for Web, I assume I need to take the video down first and then attach it again. Is that the recommended order?

**A:** That is the order. The video-rendering guide in the partner-built Zoom plugin for Claude lists "Detach before re-attaching" as a key point for changing quality. Call `detachVideo()` for the participant, then call `attachVideo()` with the new `VideoQuality` value. In the guide's example, the container is then emptied and the newly returned element is appended:

```javascript
await stream.detachVideo(participant.userId);
const element = await stream.attachVideo(participant.userId, quality);

const container = document.getElementById(`video-${participant.userId}`);
if (container) {
  container.innerHTML = '';
  container.appendChild(element);
}
```